**Modernizing a wedding-venue site written in PHP**

A freelancer inherits a wedding-venue booking site that uploads seating charts for Claude through `$client->beta->files`, and wants to know whether that line is outdated.

Anthropic's PHP SDK offers the Files API in two namespaces. `$client->files` is the stable one and suits regular uploads such as seating charts, since the Files API no longer needs a beta header. `$client->beta->files` is the beta one. Its classes live in `Anthropic\Beta`, it takes beta names in `betas`, and it serves Files features that are in beta.

What the inherited line does depends on the installed version. From release 0.45.0 on, the beta namespace no longer sends `files-api-2025-04-14`. Earlier releases send that header even when no betas are passed, and such requests keep working with the beta response shapes. Calling `$client->files` moves the site to the stable shapes.